Developers who call `claude-haiku-4-5-20251001`, `claude-haiku-5-5`, `claude-sonnet-4-6`, `claude-sonnet-5`, `claude-sonnet-5-5` or `claude-sonnet-5-6` can run their own code around the Anthropic SDK's HTTP requests. So can those who call `claude-opus-4-5-20251101`, `claude-opus-4-6`, `claude-opus-4-7`, `claude-opus-4-8`, `claude-opus-5`, `claude-opus-5-5` or `claude-opus-5-6`. The same is true for `claude-mythos-preview`, `claude-mythos-5`, `claude-mythos-5-1`, `claude-mythos-5-2`, `claude-fable-5`, `claude-fable-5-1` and `claude-fable-5-2`. All twenty are supported by the feature that provides this interception, SDK middleware.